**Decision Guide: What to Ask the Langfuse Plugin For**

The Langfuse plugin for Claude Code offers skills for five kinds of work with Langfuse, an open-source platform for engineering applications built on large language models (LLMs). A user reaches these skills by describing the task to Claude in natural language. The cases below pair each need with an example request from the plugin's marketplace listing.

**If the application needs tracing and observability,** ask "Set up Langfuse tracing in my project". The plugin's guided instrumentation workflow assesses the existing setup and adds proper span hierarchy, token tracking and masking of PII (personally identifiable information).

**If prompts are hardcoded and belong in Langfuse's managed prompt system,** ask "Migrate my hardcoded prompts to Langfuse".

**If the goal is to inspect traces or datasets,** ask "Query my recent traces using the Langfuse CLI". Both kinds of data are queried through that command-line tool.

**If changes should face automated regression checks,** ask "Add a Langfuse experiment gate to my CI pipeline". The plugin configures CI/CD experiment gates, and its gating works through the `langfuse/experiment-action` GitHub Action, which performs automated quality checks on pull requests.

**If the need is information about Langfuse,** put it as a question, such as "How do I capture user feedback with Langfuse?". Looking up Langfuse documentation, SDK usage and integration guides is the fifth of the plugin's skill areas.